**Which safety assessments does the anthropics/healthcare clinical trial protocol template list?**

Section 8.2, Safety and Other Assessments, of the template in the clinical-trial-protocol skill names ten kinds, to be included as applicable:

1. Physical examination
2. Vital signs
3. Electrocardiograms (EKGs)
4. Radiographic or other imaging assessments
5. Biological specimen collection and laboratory evaluations
6. Special assays or procedures required
7. Counseling procedures, including any dietary or activity considerations
8. Assessment of study intervention adherence
9. Questionnaires or other instruments for patient-reported outcomes, such as a daily diary
10. Assessment of adverse events

The template says a protocol "may include" a list and description of these, so a trial covers the ones that apply to it.